Some Claude API failures should be fixed instead of retried. A badly formed request or bad parameter comes back as 400 `invalid_request_error`, and an oversized request as 413 `request_too_large`. A missing or invalid API key produces 401 `authentication_error`, while a credential that lacks permission produces 403 `permission_error`. Payment trouble is reported as 402 `billing_error`. An unknown endpoint, or a model that is missing or unavailable to your organization, yields 404 `not_found_error`. Retry logic should exclude all six of these status codes.